**Case study: six client assertions, one accepted by Claude Platform OAuth**

A client assertion is the JWT, signed by an app's identity provider, that authenticates the app to `auth.claude.com` in Claude Platform OAuth (beta). Suppose an app has this setup. Its issuer is registered through Workload Identity Federation as `https://idp.example.com` and has the default maximum lifetime. Its subject pattern matches only `workload:prod:claude-integration-backend`. Its JWKS (the provider's set of keys) holds one signing key, with `kid` `k1` and `alg` `ES256`.

**Assertion A** uses `ES256` and `kid` `k1`, has the registered `iss`, the production `sub` and the configured `aud`, and carries `iat` 1791230000 with `exp` 1791230300. All five required claims are present and the lifetime is 300 seconds, so it passes. Each remaining assertion changes one thing.

- **B** sets `exp` to 1791237200. Two hours after `iat` exceeds the 1-hour default maximum.
- **C** is signed with `HS256`. HMAC algorithms (`HS256`, `HS384`, `HS512`) are rejected, as is `none`. The allowed list is `RS256`, `RS384`, `RS512`, `ES256`, `ES384`, `ES512`, `PS256`, `PS384` and `PS512`, the same as in the Workload Identity Federation reference.
- **D** names `kid` `k9`. The header's `kid` has to identify a key in the JWKS.
- **E** names `k1` but is signed with `ES384`. The algorithm is allowed, yet the key declares `ES256`, and a declared `alg` must be the one that signed.
- **F** has a staging workload as `sub`, which misses the subject pattern.

Two changes to the setup alter these outcomes. Adding a signing key without a `kid` makes the entire JWKS unusable, which stops A as well. Widening the subject pattern admits more JWTs, because `auth.claude.com` accepts any JWT from the provider that fits the pattern and the claim conditions. Both settings can be narrowed.